It is late in an on-call shift, and Amara has only a terminal open. A teammate says he asked for a bigger Claude spending allowance and wants to know where things stand. Amara would like an answer without writing a program.

One curl command against the Claude API's Get Spend Limit Increase Request endpoint retrieves the record. She puts the request's ID in the shell variable `SPEND_LIMIT_INCREASE_REQUEST_ID` and the API key in `ANTHROPIC_API_KEY`, then runs:

```bash
curl https://api.anthropic.com/v1/organizations/spend_limit_increase_requests/$SPEND_LIMIT_INCREASE_REQUEST_ID \
    -H 'anthropic-version: 2026-10-21' \
    -H "Authorization: Bearer $ANTHROPIC_API_KEY"
```

The key travels as a Bearer token in the `Authorization` header. That header is wrapped in double quotes so the shell expands the variable. The `anthropic-version` header is optional for this endpoint. A 200 response contains the spend limit increase request as JSON.